**Q: `claude plugin enable formatter --scope user` errors out. Why?**

Most likely the plugin is declared at a different scope, and `user` doesn't take precedence over it. Claude Code writes an override at an undeclared scope only when that scope outranks the one where the plugin is declared. For any other scope, the command fails with a message such as:

```text
Plugin "formatter" is installed at project scope, not user. Use --scope project or omit --scope to auto-detect.
```

The message gives you both fixes. Name the declaring scope, or drop the flag so Claude Code checks local, project, then user settings and uses the first that mentions the plugin:

```bash
claude plugin enable formatter --scope project
claude plugin enable formatter
```